**Q: I'm on a subscription, not an API key. Does Claude Code show me anything about per-model usage or caching? I also saw a footer note about uncached tokens after a long break.**

Both came with Claude Code 2.1.92 on April 4, 2026. That release added a per-model breakdown and a cache-hit breakdown to the `/cost` command for subscription users, so `/cost` is the place to look.

The footer note was a separate change in the same version, and it applied to Pro users. When a Pro user returned to a session after the prompt cache had expired, Claude Code showed a hint in the footer with roughly how many tokens the next turn would send uncached. The number is an approximation, not an exact count.